**Q: Ticket-deflector, refund-denial example: what's the sequence once the owner forwards the email?**

In deny-refund-request.md, the worked example for the ticket-deflector skill in Anthropic's Small Business plugin, the run goes in this order:

1. Look up the customer's transaction in PayPal.
2. Look up the customer's contact record in HubSpot.
3. Check the written refund policy and the relevant help-centre article.
4. Draft a reply and present it to the owner.
5. Get the owner's approval.
6. Skip the refund approval prompt, since no refund is being issued.
7. Send the reply through Gmail and log a note on the HubSpot contact.
8. Report the outcome back to the owner.

The email goes out only after the owner has read the draft and approved it.